A game studio builds two things with Claude. Character dialogue uses direct Messages API calls to `claude-haiku-5-5` through Claude Models on Google Cloud (Anthropic managed), and a bug-triage helper runs in Managed Agents. Both teams want to know why cached reads sometimes vanish.

Cache diagnostics, which compares consecutive requests and reports where the prompt diverged, covers only the first case. It is available on every model through the Messages API, on both the Claude API and Claude Models on Google Cloud (Anthropic managed), with stable status on each. The dialogue team can add a `diagnostics` object to each request, passing `null` as `previous_message_id` on the first turn and the prior response's `id` afterward, without switching models or platforms. The feature is not available in Managed Agents, so the triage helper cannot use it.